**Budgeting Claude Sonnet 5.5. Need the rates, including caching and batch.**

All prices are per million tokens (MTok). Claude Sonnet 5.5 bills $2 for input and $10 for output. Prompt caching has three rates of its own:

| Item | Price / MTok |
| :---- | :---- |
| 5-minute cache write | $2.50 |
| 1-hour cache write | $4 |
| Cache read | $0.10 |

Requests sent through the Batch API get a 50% discount on both input and output, which works out to $1 and $5 per MTok for this model.

Writing to the cache costs more than ordinary input, and reading from it costs far less. The $0.10 read price belongs to Claude Sonnet 5.5; cache read pricing differs by model, so don't reuse that figure when budgeting for another one without checking.